An electrical contractor is comparing two journeyman applicants. One attended a well-known school and worked for a national firm; the other spent six years at a three-person outfit nobody has heard of. He assumes the first one starts ahead.

Under the hiring-screener skill in Anthropic's small-business plugin, neither starts ahead. Its fair-screening reference puts school name or prestige off-limits, calling it a proxy for class and money and a weak predictor of trade performance. Employer prestige or brand name is off-limits too: the instruction is to score the work described and disregard the logo it was done under. In the reference's words, "A big name buys no points and a small shop loses none."

Claude is told to read what each electrician did on the job and match it to the posted requirements. Identical work at the national firm and the small outfit gets the same score.